A developer documenting the history of a warehouse chat assistant needs Anthropic's in-depth material on Claude Haiku 3.5 and Claude Sonnet 3.5, which the first version used. He searches for two web pages on the main Anthropic site, one for each model.

What he wants is a single file on a different host. The Claude Haiku 3.5 and Sonnet 3.5 System Card documents both models together, and it is published as a PDF on www-cdn.anthropic.com:

https://www-cdn.anthropic.com/c7822cdc35ad788ec87e14b3a9d45010f1f86c38.pdf

A system card is Anthropic's detailed documentation of Claude models. Because this file name contains no model names, it can't be guessed from them. He can copy the address above or follow the entry on the Model cards page of the Claude Platform documentation.